"What would this cost and when could it arrive?" is the question that a print buyer can, by Print.com's account, get answered in a couple of messages with Claude. The buyers Print.com has in mind include creative professionals who need a banner, franchise businesses placing a flyer run and print resellers working out the price of a job. The product aimed at them is the Print.com connector for Claude, from Print.com BV.